**Tool reference: the Clarify plugin for Claude**

The Clarify plugin connects the Clarify CRM to Claude. Its marketplace listing names 24 tools, grouped below by the subject each name refers to.

| Area | Tools |
|---|---|
| User and schema | `get-current-user`, `get-schema` |
| Records and data | `get-records`, `create-records`, `update-records`, `merge-records`, `query-data`, `add-comment` |
| Leads | `find-leads`, `import-leads` |
| Lists | `get-lists`, `create-list`, `update-list` |
| Campaigns | `create-campaign`, `get-campaign`, `list-campaigns`, `update-campaign` |
| Custom objects | `create-custom-object`, `update-custom-object` |
| Fields | `create-or-update-fields`, `delete-fields` |
| Agents | `create-or-update-agent`, `delete-agent`, `get-agents` |

Several rows correspond to capabilities that Clarify's listing describes in prose. On leads, it says users can find and import new leads matching their ICP (ideal customer profile) directly from the conversation. It also says that tasks, lists and outbound sequences can be created automatically. On agents, it says users can build and configure Clarify Agents from Claude to automate their entire GTM (go-to-market) motion.

The names follow a few patterns. Custom objects have separate tools for creating and updating, whereas fields and agents each combine both actions in a single tool, `create-or-update-fields` and `create-or-update-agent`. Only two tool names begin with "delete": `delete-fields` and `delete-agent`. Campaigns have both a singular `get-campaign` and a plural `list-campaigns`.